To let an agent change both halves of a pet-adoption site, a developer has been copying server code into the web client's repository before each run. The copies drift out of date within days.

Claude Managed Agents (beta, header `managed-agents-2026-04-01`) can mount several GitHub repositories in one session. Each codebase gets its own `github_repository` entry in the session's `resources` array, spelled `Resources` in C# and Go. In this Python list, every entry carries a `url`, a `mount_path` naming the sandbox directory to clone into, and an `authorization_token`:

```python
resources = [
    {
        "type": "github_repository",
        "url": "https://github.com/org/frontend",
        "mount_path": "/workspace/frontend",
        "authorization_token": "ghp_your_github_token",
    },
    {
        "type": "github_repository",
        "url": "https://github.com/org/backend",
        "mount_path": "/workspace/backend",
        "authorization_token": "ghp_your_github_token",
    },
]
```

The agent finds the client under `/workspace/frontend` and the server under `/workspace/backend`. Both entries belong in the creation request, because changing the mounted repositories afterward requires a new session.